**Where does Claude Cowork run? Can it touch my files and apps?**

Claude Cowork, Anthropic's knowledge work agent, runs in the Claude desktop app. From there it can both read and write local files, so it opens existing material on your computer and also saves its output as files. It works across connected apps as well; Anthropic's June 5, 2026 article on the Claude Cowork product guide names Slack and Google Drive as examples of such apps. Put together, the desktop app is where Claude Cowork operates, and local files plus connected apps are what it works with.